**Q: `ant apply` printed `refusing to apply` in the Linear × Claude Managed Agents quickstart. What now?**

That message from the `ant` CLI means a resource was changed or archived in the Console. In this project (`managed-agents/linear` in anthropics/claude-quickstarts), `ant apply` creates resources such as the agent and environment from local files, records their IDs in `claude-lock.json`, and on re-runs pushes file edits onto those same resources. A `--force` flag exists, but the project's CLAUDE.md tells Claude to show the user the reason before reaching for it. If Claude is guiding your setup, its instruction is to put that reason in front of you first.